What should happen when a replayed conversation no longer matches what Claude originally saw? A developer faces that question for two products on the Claude API with Claude Fable 5.2: an internal log-triage tool that only ever appends messages, and a public trivia host that still trims old tool results.

Preserved thinking records the `system` prompt, `tools` and earlier messages in each `thinking` block's `signature`, and `prefix_mismatch_behavior` decides the outcome of a mismatch. With `"error"`, the request fails loudly. That suits the triage tool, where a mismatch can only mean a bug. With `"drop_block"`, the reasoning after the edit point is lost and the request is still served. That suits the trivia host as a stopgap while the trimming is repaired, since `"error"` must stay out of production while a measured cause remains unfixed. The developer sets the value explicitly in both products and logs `input_transformations` or the 400s.